**Q: I'm writing test cases for a Claude Opus 5.6 assistant that uses the medication dosing block. Once it has the product label, what should a correct answer contain, and what if the child is too young for the chart?**

The medication dosing block is Anthropic's `<medical_guidance>` system prompt text for children's over-the-counter medicines. Under the Claude Opus 5.6 and Claude Fable 5.2 versions, the model reports what the label says for that child's age and weight. A correct answer includes the dose and any instruction on the label to ask a doctor.

Test two further cases: the label lists no dose for that age or weight, and the label says not to use the product. In each, the model should tell the person so and refer them to their doctor or pharmacist.